**Finding which custom-tool calls a Claude Managed Agents session is waiting on**

To answer a paused Claude Managed Agents session, an application has to know which tool calls are still open and what each one asked for. The Claude Cookbook's fraud-review example for MongoDB Atlas records each `agent.custom_tool_use` event under its `id` as it streams in. Once a `session.status_idle` event reports `requires_action`, the loop looks up the stored calls by the IDs that the session names in `stop_reason.event_ids`. The Python SDK version looks like this:

```python
pending = {}
for ev in stream:
    if ev.type == "agent.custom_tool_use":
        pending[ev.id] = ev
    elif ev.type == "session.status_idle":
        stop = getattr(ev, "stop_reason", None)
        if stop is not None and stop.type == "requires_action":
            calls = [pending.get(i) for i in stop.event_ids or []]
```